# How to share Claude Code rules across projects

Rules are markdown instruction files that Claude Code loads from `.claude/rules/`. There are two ways to reuse one set in several repositories.

## Option 1: symlink them into each project

The directory supports symlinks to a folder or to a single file:

```bash
ln -s ~/shared-claude-rules .claude/rules/shared
ln -s ~/company-standards/security.md .claude/rules/security.md
```

When a link's target sits outside your working directory, Claude Code handles it like an external import. Two limits follow:

1. Nothing linked loads until you approve external imports for that project.
2. After approval, only linked rules that have no `paths` field load. The `paths` field is the frontmatter setting that scopes a rule to matching files.

Keep the target off the network. A `.claude/rules/` or `CLAUDE.md` symlink that points to a UNC share such as `\\server\share`, or to anything under `/net` or `/Network`, isn't followed and its instructions don't load. Claude Code avoids the lookup because it can contact the host the path names. Targets under `\\wsl$` don't count as network paths.

## Option 2: make them user-level rules

Files in `~/.claude/rules/` apply to every project on your machine and load without the external-import approval. This location fits personal preferences you want everywhere:

```text
~/.claude/rules/
├── preferences.md
└── workflows.md
```

If you set the `CLAUDE_CONFIG_DIR` environment variable, the location changes: user-level rules go in `$CLAUDE_CONFIG_DIR/rules/`. You can carry over what you already have by making that folder a symlink to `~/.claude/rules`.